With `thinking: {type: "adaptive"}` in a Claude API request, the developer has no thinking token budget to tune. This setting is called adaptive thinking, and on models that support it Claude determines the thinking depth separately for each request. It suits cases where the developer wants Claude to control when and how much to think.

```
thinking: {type: "adaptive"}
```